Sett was building toward a fully autonomous user acquisition agent at the time of Anthropic's case study. The plan was to connect creative generation to performance data and to contextual signals about how players engage with playable ads; early versions were in development and some components were in production. The system could already spot parts of an ad that weren't working, such as a puzzle too difficult for players to complete, and automatically ideate simplifications for the next iteration.